**I put `NO_COLOR` in the `env` block of my settings.json, but Claude Code's interface is as colorful as ever. What did I get wrong?**

Nothing in the syntax; the location is the issue. `NO_COLOR` and `FORCE_COLOR` defined in Claude Code's `env` setting are passed only to the subprocesses Claude Code starts. They have no effect on Claude Code's own interface.

To change the colors of the interface itself, set the variable in your shell first and then launch `claude`. Keep it in `env` as well if you also want it defined there for the commands Claude Code runs.